An online course company drafts whole workbooks in bulk and wants each to come back as one very long answer. The Java developer's requests use `.model("claude-opus-5-6")`, and the plan is to allow up to 300,000 output tokens per workbook, with Claude Sonnet 5.6 as a second choice.

Neither model fits that plan. The 300,000 figure comes from the `output-300k-2026-03-24` beta, which raises the `max_tokens` cap for Message Batches, the asynchronous way of running Messages API requests on Claude Platform. It applies to supported models only, and Claude Opus 5.6 and Claude Sonnet 5.6 are both unsupported.

To get the higher cap, the developer has to choose a model that supports the beta. In the Claude Java SDK, that batch goes through `client.beta().messages().batches()` with `.addBeta("output-300k-2026-03-24")` on the outer `BatchCreateParams` builder. Batches that stay on Claude Opus 5.6 or Claude Sonnet 5.6 cannot use the raised cap.